**I'm a wet-lab biologist who has never used an AI tool. I assume Claude Academy's science course is really meant for bioinformatics people who already know this stuff. Is that right?**

No, bench scientists are part of the intended audience. The Claude Academy course AI Fluency for Scientists (beta) is for working scientists in the life sciences, and it covers three kinds of them: bench, computational and clinical. It requires no AI experience, so having never used an AI tool does not rule you out. The opening section, Lay the groundwork, has you plan how you will collaborate with an AI and set rules for the data you are comfortable sharing, before you give the AI your work.